**Is there a named pattern for surviving dropped session streams?**

*A teammate mentioned a standard way to recover when a Claude Managed Agents event stream cuts out partway through a turn, but couldn't recall the name or steps. We use the Rust SDK.*

It's called lossless stream reconnect, and it has three steps. First, open the SSE stream again:

```rust
let events = client.beta().sessions().events();
let mut stream = events.stream(&session.id).await?;
```

Second, read the session's history with `events.list(&session.id).auto_pager()`. The history is needed because a newly opened stream delivers only later events. Third, skip every event whose ID you have already handled. Apply it both when the stream ends early and when `try_next()` returns an error, since either can happen before the turn is over. These are beta methods.